Freeing resources in a Zoom immersive layout means removing elements that are no longer used, according to the performance tips in the Zoom plugin from anthropics/knowledge-work-plugins; the Layers API methods for this are `clearParticipant`, `clearImage` and `clearWebView`. Those tips also give 0-10 as the range to stay within for stacking values. The plugin's samples put backgrounds at 0, participants at 1 and a webview overlay at 2, set through the `zIndex` parameter:

```javascript
await zoomSdk.drawWebView({
  x: 400, y: 600,
  width: 480, height: 100,
  zIndex: 2
});
```